Exactly 100 tool servers are on the list that a staffing agency's developer wants Claude to reach through one private connection, so she believes the plan just fits. The sign-in service that those tools use sits on a separate page of her notes.

On a Claude Enterprise MCP tunnel, the 100-route maximum covers every route, and a route for an OAuth authorization server is one of them. If the sign-in service gets a route on this tunnel, her total is 101.

Exceeding the limit costs more than the last route added. Above 100, the tunnel stack's tunnel client, the part that connects to the tunnel and receives its requests, can't connect at all, and none of its routes work. With one authorization server route in the count, 99 routes remain for the agency's MCP servers.